Copying old memory, chats, and a task list into a private project is an option on Pro, Max, and Ultra plans, while downloading the same items works on every plan. Both choices depend on the user's organization permitting them. They apply to data from Dispatch, the Claude Cowork feature that Anthropic reported as retired on December 11, 2026. Users need to act themselves, since Anthropic says Dispatch memory and chats "don't move on their own."